A teaching assistant is preparing a model solution for undergraduates. His draft includes a check of small cases, an approach he tried and abandoned, and an aside he never uses. All of it is true, so he hesitates to remove any of it.

The "What to cut" step of the Presentation Pass Prompt in Anthropic's math-olympiad plugin settles the matter. That prompt, kept in `presentation_prompts.md`, guides the rewriting of a proof that has already been verified. The step asks which steps verify without illuminating. It describes discovery as leaving "a debris field": sanity checks, dead ends backed out of, and remarks such as "note that X (we won't use this)". The instruction is to delete them. The test for any paragraph is whether it can be removed while the proof "still compiles in the reader's head"; if so, the paragraph goes.